**Vault created. How do I put a credential in it? Ruby, Claude Managed Agents.**

Call `client.beta.vaults.credentials.create`, which belongs to the beta namespace of the Ruby SDK. The ID of the vault (the store for MCP server credentials) goes first as a positional argument. After it come two keywords: `display_name:` labels the credential and `auth:` holds its details.

```ruby
credential = client.beta.vaults.credentials.create(
  vault.id,
  display_name: "Alice's Slack",
  auth: {
    type: "mcp_oauth",
    mcp_server_url: "https://mcp.slack.com/mcp",
    access_token: "xoxp-...",
    expires_at: "2026-04-15T00:00:00Z",
    refresh: {
      token_endpoint: "https://slack.com/api/oauth.v2.access",
      client_id: "1234567890.0987654321",
      scope: "channels:read chat:write",
      refresh_token: "xoxe-1-...",
      token_endpoint_auth: {
        type: "client_secret_post",
        client_secret: "abc123..."
      }
    }
  }
)
```

Here `vault` is the object returned by `client.beta.vaults.create`. Save `credential.id` from the result, since rotating the credential later requires it.